`meeting.started` and `meeting.ended` are the Zoom webhook events that bracket a meeting. According to the meeting event reference in the partner-built Zoom plugin for Claude (anthropics/knowledge-work-plugins), `meeting.started` fires when the host starts the meeting, and its key payload fields are `id`, `topic`, `host_id` and `start_time`. The same reference says `meeting.ended` fires when the meeting ends and lists three key fields for it: `id`, `end_time` and `duration`.